**What is "Use a different login" for when testing connector sign-up?** I've only ever clicked **Continue with Claude**.

**Answer:** It checks the third of three paths on your connector's claude.ai test page (signing in with Claude is in beta):

1. **New sign-up:** Click **Connect**, then **Continue with Claude**, and finish connecting. Expect the pages you saw on your test server.
2. **Signing back in:** Log out of your product, click **Test again**, then **Continue with Claude**, and finish connecting.
3. **Your login page:** Log out again, click **Test again**, then **Use a different login**. Your login page should appear. Click your Claude sign-in button and finish connecting.

The second and third paths should both land in the account that the first one created.